A skill in Claude in Chrome, the Chrome extension for paid plan users, is a saved workflow that Claude follows the next time it is needed. After a workflow succeeds, or when the same request keeps coming up, the user asks Claude to save it as a skill. From then on, typing / lets the user select it and trigger the workflow instantly. Users who still have the classic side panel save the workflow as a shortcut instead.